One question to ask before testing a team of models in a Claude app is whether the task leaves behind something that can be looked at and checked. If it does, a second model has a useful role, because checking work is transferable across models even though capability is not. An eval-driven cost search counts this situation among the few that deserve a preflight for a multi-model topology, and describes it as a task with a visible, checkable artifact.